Apple Inc. has no affiliation with, and has not endorsed, the Claude marketplace extension that lets Claude send, read and manage iMessages on a Mac. Although the extension acts on Apple's own Messages app, its listing on claude.com disclaims any such tie to Apple. The extension in question is Read and Send iMessages.